An engineering lead named Tomás has three versions of a documentation chatbot and has been pasting their scores into a slide by hand. He wants one picture that shows which version answers best.

The Claude Cookbook's retrieval augmented generation (RAG) guide, published July 2, 2024, includes a Python function, `plot_performance`, for exactly this comparison. It orders the methods from lowest to highest share of correct final answers:

```python
results.sort(key=lambda x: x["end_to_end_accuracy"])
```

It then draws a grouped bar chart with matplotlib and seaborn. Each of the five metrics (precision, recall, F1, mean reciprocal rank and end-to-end accuracy) gets a group, and each method gets one bar in every group. Bars carry value labels to two decimals, and `plt.ylim(0, 1)` fixes the vertical axis from 0 to 1. Because the sort is ascending, the method with the best end-to-end accuracy sits rightmost in each group.